**Worked example: one lookup table for renamed Zoom Phone webhook events**

Suppose an integration handles three Zoom Phone webhook events: a deletion event and two completion events, one for the callee (the party who is called) and one for the caller. According to the migration notes in the phone skill of the Zoom plugin, a partner-built Claude plugin in the anthropics/knowledge-work-plugins repository, each of these events is renamed twice, from a `call_log` name to a `call_history` name and finally to a `call_element` name.

The deletion event goes from `phone.call_log_deleted` to `phone.call_history_deleted` to `phone.call_element_deleted`. The callee event starts as `phone.callee_call_log_completed`, becomes `phone.callee_call_history_completed`, and ends as `phone.callee_call_element_completed`. The caller event follows the same route from `phone.caller_call_log_completed` through `phone.caller_call_history_completed` to `phone.caller_call_element_completed`.

That makes nine names for three events. An illustrative table can point each earlier name at the last name in its chain:

```json
{
  "phone.call_log_deleted": "phone.call_element_deleted",
  "phone.call_history_deleted": "phone.call_element_deleted",
  "phone.callee_call_log_completed": "phone.callee_call_element_completed",
  "phone.callee_call_history_completed": "phone.callee_call_element_completed",
  "phone.caller_call_log_completed": "phone.caller_call_element_completed",
  "phone.caller_call_history_completed": "phone.caller_call_element_completed"
}
```

This table translates event names only. For the data itself, the plugin's compatibility strategy recommends adding adapters for old and new field names during transition windows. An adapter here is code that translates between the two sets of names. The same strategy says to prefer v3 naming for all new features and schemas, so code written for a new feature should use v3 names from the start.